`defer_loading` is the flag that works with Claude Platform's tool search tool on Claude 4.5 and later models. Setting it to `true` on a tool keeps that definition out of the context window until a search discovers it. The flag does not change what the request contains: all definitions, deferred or not, still go in the `tools` array. One limit applies. At least one tool has to stay non-deferred, and that is normally the tool search tool itself, which should never carry the flag.

```json
"defer_loading": true
```